Ground rule 1 of `/claude-api latency-optimize` sets two conditions before any change counts as a win: the project's eval, its quality test, must show that quality held, and a measurement must show that the wait fell on this workload. Edits that shorten or tidy a Claude prompt get no exemption. Each one, including those suggested by the `prompt-audit` subcommand, is described as a proposal until both results are in. Without an eval, any timings are labeled "quality not checked".